**Our Claude Opus 4.6 code sends a beta header to get the million-token context. We need to keep that on Claude Opus 5.6 or we lose the big window, right?**

No, you can delete it. Claude Opus 5.6 provides its entire 1M token context window with no beta header at all. Removing any header you send for that purpose is a recommended cleanup when you migrate, and it applies whether you're coming from Claude Opus 4.6 or Claude Opus 4.7.

Limit the cleanup to headers meant for the context window. Features that are in beta on Claude Opus 5.6 still need their own headers. Task budgets, for example, require `task-budgets-2026-03-13`.